**Applying console settings without banning API keys**

*Q: We want Claude Code to pick up our Enterprise Admin Console settings, but some developers still need API keys. I thought `forceLoginOrgUUID` was the only option. Is there another?*

There is: the `allowedAdminConsoleOrgUUIDs` managed setting, which Claude Code 2.1.336 added on December 3, 2026. It applies the settings of an organization managed in Anthropic's Enterprise Admin Console after sign-in. The difference from `forceLoginOrgUUID` is the one you care about, because `allowedAdminConsoleOrgUUIDs` still allows API keys and tokens and `forceLoginOrgUUID` does not. For a team where people sign in to the console organization and get its settings while API keys and tokens stay usable, `allowedAdminConsoleOrgUUIDs` is the setting that fits.